# Flashcards: preparing a nightly batch job for Claude Sonnet 5.6

The scenario for this deck is a batch job that tags product listings with structured outputs. It runs on Claude Sonnet 5.5 with thinking off and is moving to Claude Sonnet 5.6.

**Front:** Which command asks Claude to report what would break while leaving the code alone?
**Back:**

```text
/claude-api list what breaks moving to claude-sonnet-5-6. Don’t edit code.
```

**Front:** The job runs through a cloud platform. What comes before the code update?
**Back:** Checking that platform's model ID and setup.

**Front:** Can the job keep thinking disabled on Claude Sonnet 5.6?
**Back:** No. Adaptive thinking applies to all Claude Sonnet 5.6 requests. A job that had thinking off should move to adaptive thinking at `low` effort.

**Front:** Name both ways to request adaptive thinking.
**Back:** Send `thinking: {"type": "adaptive"}`, or omit the `thinking` field, which C# and Go spell `Thinking`.

**Front:** The job sends the `output-300k-2026-03-24` beta header. What does it do on each model?
**Back:** On Claude Sonnet 5.5 it lifts the output limit for batch requests. On Claude Sonnet 5.6 it has no effect.

**Front:** What happens to a Claude Sonnet 5.6 batch request with `max_tokens` above the standard limit, header included?
**Back:** It returns an error. Lower `max_tokens` (`maxTokens` in Java and PHP, `MaxTokens` in C# and Go) to fit the standard limit.

**Front:** The tagging schema contains `nullable`, and Claude Sonnet 5.5 never complained. Is it safe?
**Back:** No. With structured outputs or strict tool use, Claude Sonnet 5.6 returns a 400 error for most keywords that JSON Schema doesn't define. Remove or replace `nullable` and similar keywords.